**Q: Where's the read-only toggle when generating Amplitude keys for Claude Tag?**

There isn't one. An Amplitude key pair (project API key plus secret key) has no read-only option, and the pair that runs analytics queries can also call Amplitude's write and user-deletion endpoints. You impose the limit on the Claude Tag side by restricting the credential to `GET` requests, after which the key pair authenticates read requests only.

Keep in mind how much a read covers. It includes everything those APIs return for the project, among them raw event export and the event streams of individual users. Turn the Amplitude connector on only in channels whose members may see that data.